Zero data retention (ZDR) on Claude Models on Google Cloud (Anthropic managed), the Anthropic-run Claude API accessed through a Google Cloud project, is something you request by contacting your Anthropic account representative. An arrangement doesn't transfer between organizations. If another Anthropic organization of yours already has ZDR, that arrangement doesn't carry over to the organization you use for Claude Models on Google Cloud (Anthropic managed).